**How to structure requests so earlier reasoning survives**

When a conversation with Claude Mythos 5.2 begins, the code builds `system` and `tools` once and stores them; every later request carries that same copy. When a response arrives, the assistant turn is saved untouched and sent back that way, even where a thinking block has no text. When something new must be communicated, it goes in a fresh message at the end and stays there. These practices keep thinking valid under the prefix check that models with preserved thinking run, and an integration that follows all three is called append-only.